Work in an unmanaged location and a bypass of the firm's conflicts discipline are the two consequences that Anthropic's brief-section-drafter skill attaches to drafting without intake. The reason lies in what intake provides: the conflicts check, the per-matter files `matter.md` and `history.md`, and the `_log.yaml` row the skill depends on. All three come from matter intake, run as `/litigation-legal:matter-intake` in the litigation-legal plugin of the claude-for-legal repository.